The snowflake-api skill belongs to the Snowflake plugin in Anthropic's claude-tag-plugins GitHub repository, a collection of plugins that connect @claude to common SaaS services, with one plugin per service. Its file `references/api.md` is an endpoint reference for the Snowflake SQL API v2. That reference gives the base URL for requests as a template with the account name supplied by a variable:

```
https://${SNOWFLAKE_ACCOUNT}.snowflakecomputing.com
```